**Questions and answers about Versori Skills**

*What does "research-first" mean for this plugin?*
Versori uses the phrase for the way its Versori Skills plugin produces code. API documentation, meaning the reference material for an application programming interface, is gathered, and code generation is then grounded in that material. The description is Versori's own and appears in its marketplace listing.

*Which language and tools are involved?*
According to Versori, the workflows that Claude generates with the plugin are written in TypeScript and are type-safe. Validation runs locally, and Deno is the tool named for that job. The integrations themselves are built with the Versori platform and the versori-run SDK, where SDK stands for software development kit.

*Does the plugin stop at writing code?*
No. Versori's listing describes work on both sides of code generation. It says that Claude can bootstrap a project and configure systems and connections, and it says that Claude can also run the local Deno validation and deploy to production.

*What kind of work is it for?*
The skills in the plugin are for building data integrations. A developer who plans an integration on the Versori platform with versori-run is doing the kind of work that the listing describes.

*Who makes it, and where is it listed?*
Versori makes the plugin. Its listing is among the plugins in the Claude marketplace on claude.com, under the name Versori Skills.